**Before I scope two weeks for a homegrown Claude cost dashboard with alerts, has a vendor already built this?**

Seven have. CloudZero, Datadog, Grafana Cloud, Harness, Honeycomb, Tempo and Vantage offer ready-to-use integrations for monitoring Claude API usage and cost without custom code. The partner integrations provide dashboards, alerting and analytics, which covers what you planned to build. If your company already runs one of these platforms, check its Anthropic integration first.

Building your own remains an option. In that case, a new integration should use the Usage and Cost Analytics API, which is in beta, rather than the legacy Usage and Cost API that is supported for Claude Console organizations.